**Q: Which `registryType` for a NuGet package, and which feeds work?**

The value is `"nuget"`, and one feed works: the MCP Registry currently supports only the official NuGet registry, `https://api.nuget.org/v3/index.json`. The MCP Registry, which lists Model Context Protocol (MCP) servers, is in preview, so breaking changes may occur before general availability.

Set the type on the package entry in the `packages` array of `server.json`, next to an `identifier` such as `Username.AzureDevOpsMcp`:

```json
{
  "registryType": "nuget",
  "identifier": "Username.AzureDevOpsMcp",
  "version": "1.0.0",
  "transport": {
    "type": "stdio"
  }
}
```

That entry belongs to a server whose top-level `name` is `io.github.username/azure-devops-mcp`.